Omar, a platform engineer, operates the runner behind his company's Claude Code self-hosted environment. A developer says a session didn't behave as expected, so Omar reads the runner's log and finds a line that begins `This folder is not trusted, so`. He wonders which option governs whether a folder counts as trusted.

When that message appears in a Claude Code self-hosted runner's log, it relates to two things: the `--trust-workspace` flag and MCP servers. MCP is the open standard that Claude Code uses to connect to such servers and their tools.

Omar reads the remainder of the log line, since the words after "so" complete the sentence. He then looks up `--trust-workspace` and the MCP servers topic in the Claude Code documentation, the two places this message is directed.